**Four common misconceptions about IAM on Claude Platform on AWS**

Access to Claude Platform on AWS is controlled with AWS IAM actions in the `aws-external-anthropic` namespace. The beliefs below sound reasonable but lead to wrong policies.

*"A broad enough policy unlocks any Claude API endpoint."* Permissions cannot add routes. The platform serves only those public API routes that have an IAM action mapped to them, and its gateway denies every other public route as unavailable.

*"Encryption keys have to be registered through the API."* The external key routes under `/v1/organizations/external_keys` are one option, and `POST` on that path needs `RegisterKey`. The Claude Console is another place to register an encryption key and attach it.

*"Archiving anything inside a session takes `ArchiveSession`."* That action authorizes `POST /v1/sessions/{id}/archive`, which targets the session itself. A thread within the session is archived with `POST /v1/sessions/{id}/threads/{id}/archive`, and that call is checked against `UpdateSession`. Looking at threads takes `GetSession`, whether the caller lists them at `GET /v1/sessions/{id}/threads`, fetches `/threads/{id}`, or reads `/threads/{id}/events` or `/threads/{id}/stream`.

*"`UpdateVault` only edits the vault's own record."* Besides `POST /v1/vaults/{id}`, it authorizes every write to the vault's credentials:

```text
POST   /v1/vaults/{id}/credentials
POST   /v1/vaults/{id}/credentials/{id}
POST   /v1/vaults/{id}/credentials/{id}/archive
DELETE /v1/vaults/{id}/credentials/{id}
```

A principal holding `UpdateVault` can therefore archive or delete a credential without `ArchiveVault` or `DeleteVault`. The reverse mistake appears on the read side: `ListVaults` does not enumerate credentials. Both `GET /v1/vaults/{id}/credentials` and `GET /v1/vaults/{id}/credentials/{id}` are authorized by `GetVault`.